**Q: I'm nervous about editing our Claude API IP allowlist while it's enforced. A colleague says the API refuses an update that leaves out the address I'm calling from. True?**

Your colleague is right. When the list is enforced and the new list leaves out the address the request came from, the Claude API's beta IP Allowlist returns `ip_allowlist_would_lock_out` with HTTP status 400. The error involves both conditions: enforcement is on, and the requesting address is missing from the new list.

The `details` object names the address in question:

```
current_ip: string
error_code: "ip_allowlist_would_lock_out"
```

`current_ip` is the address the request came from. Include a range that covers it in the new list and try again.